**How to climb the normalization ladder in data-consolidate**

The data-consolidate skill of the Claude for Manufacturing plugin reconciles mismatched identifiers with a normalization ladder: five transformations, called rungs, applied in a fixed order. Each rung is more aggressive than the one before, so stopping early is safer than going further than needed.

1. **Trim leading and trailing whitespace.** Manual exports carry trailing spaces constantly.
2. **Normalize case.** Fold to a single case, for comparison only.
3. **Normalize punctuation.** `PN-4471-B`, `PN_4471_B` and `PN4471B` collapse to one comparison form. A lost part prefix, such as `4471B` against `PN-4471-B`, also collapses, but only where exactly one part on the `parts` tab matches once its prefix is dropped. Name the prefix in the log. If two or more parts would match, as with `PN-4471-B` and `AX-4471-B`, this rung matches nothing; report the record with every candidate and let the plant say which.
4. **Restore lost leading zeros.** Match `451` to `00451` only if a zero-padded variant exists on the other side. Test for that variant and do not pad blindly.
5. **Strip the revision suffix.** `4471-B` matches `4471-B Rev 2`, because a revision is extra information and not a different part. Put the stripped revision in its own column, and state in the report that revision data existed on one side only.

The rungs are proposed to the user in two ways. Rungs 1, 2 and 3 are safe to propose as automatic. Rungs 4 and 5 change meaning, since an assumed zero or a stripped revision can be wrong, so each always carries its own proposal.